**Guides listed in the Claude Cookbooks `capabilities` README**

The README of the `capabilities` directory in anthropics/claude-cookbooks lists seven guides, in this order:

1. Classification with Claude
2. Retrieval Augmented Generation with Claude
3. Retrieval Augmented Generation with Contextual Embeddings
4. Summarization with Claude
5. Text-to-SQL with Claude
6. Knowledge Graph Construction with Claude
7. Content Policy Enforcement with Claude

Two of the seven titles name retrieval-augmented generation (RAG).